The `/pre-meeting` skill in Anthropic's Claude for Financial Advisors plugin gathers data in parallel. After the household's identity is confirmed, Claude pulls from all connected data sources at once, so one that is slow or missing degrades only its own part of the prep document. There is an exception for overlapping systems, such as two CRMs that could answer the same question: that read is held until the advisor names the book of record, meaning the one system to read for that data.